**Where the message format goes for structured outputs in Python**

Sending a message format for structured outputs changed shape during the feature's history in Anthropic's Python SDK. Beta support appeared on 2025-11-14 with release 0.73.0. On 2026-01-29, release 0.77.0 brought Structured Outputs to the Messages API and stopped sending the format in `output_format`. From 0.77.0, the format was sent in `output_config` instead. Developers reading Python code that uses `output_format` are looking at the earlier arrangement.